Root Cause Analysis is Step 2 of the Debugging Guide in the archived repository anthropics/riv2025-long-horizon-coding-agent-demo, and it has three parts. First, the coding agent reproduces the issue consistently and documents the exact steps in claude-progress.txt. Second, it isolates the problem domain: frontend, backend or integration, the specific component or file, and the last working state from `git log --oneline`. Third, it traces the data flow with logs:

```javascript
// Strategic console.log placement
console.log('[Component/Function] Input:', { param1, param2 });
console.log('[Component/Function] Processing:', intermediateResult);
console.log('[Component/Function] Output:', finalResult);
```